An operations director at a small marketing agency is comparing add-ons for Claude. Her team handles search visibility for local clients, and she wants to know whether one add-on covers most of their work or only a narrow slice of it.

The Claude marketplace listing for the Local Falcon plugin gives a count and a scope. According to that listing, the plugin offers 37 tools. The listing groups their purposes into five areas: AI visibility tracking, geo-grid rank analysis, competitor intelligence, campaign management, and Google Business Profile monitoring. Geo-grid work refers to scans that check visibility from dozens of surrounding coordinates simultaneously. She can hold those five areas against her agency's services to judge the fit. The plugin is an MCP server that connects Claude to a Local Falcon account, so the team works through that account.